Hana's company runs background jobs on queue workers that get restarted often and aren't meant to keep connections open. She needs those workers to learn when a Claude agent has finished a task.

Polling a Claude Managed Agents session (one agent run) fits that setup. The worker periodically fetches the session's events with the Python SDK:

```python
events = client.beta.sessions.events.list(session.id).data
```

The pattern is stateless and survives process restarts. It also composes cleanly with webhook handlers and queue workers that don't want to hold connections open.

The cost is latency and hidden progress. Hana sees nothing until the worker polls again, so feedback is bounded by her poll interval, and a long turn looks like silence until it's done. When she wants to watch an agent work while developing a new workflow, streaming with `client.beta.sessions.events.stream` is the better tool.